Before Claude acts on a new site during a Claude Cowork web task, a permission prompt for that site comes up. High-risk sites are on a blocklist, and each action Claude takes goes through safety checks. A Team or Enterprise organization comparing its two browser options gets all three protections with either choice, because Cowork's built-in browser (Claude's own, in the desktop app) and Claude in Chrome (the extension for the user's Chrome) run identical safety layers.